Managing runbooks from Claude, whether that means listing, fetching, creating, updating, deleting or duplicating them, or viewing their revisions and their history on tickets, is covered by a set of eight tools: `list_runbooks`, `get_runbook`, `list_runbook_revisions`, `create_runbook`, `update_runbook`, `delete_runbook`, `duplicate_runbook` and `list_ticket_runbook_history`. The Claude marketplace plugin that provides this set is Risotto.